A senior lawyer at a manufacturer wants to vet the intake questions and log formats before his team uses Claude on workplace complaints. He opens the file of the skill that starts a new matter and finds only three brief instructions and two examples. Where is the substance?

In the claude-for-legal `employment-legal` plugin from Anthropic, the `investigation-open` skill is the short entry point. The working material lives in a separate reference skill named `internal-investigation`. It holds four things: the detailed intake, the privilege-formation requirements, the sources checklist and the log templates.

The `investigation-open` skill says to load `internal-investigation` before doing substantive work, and its instructions have Claude run that skill's Mode 1 (Open). For his review, the lawyer should read `internal-investigation`, since the templates and requirements he wants to check are kept there.